**Design note: empty and missing fields when parsing the Claude API compliance activity feed**

A parser for `GET /v1/compliance/activities` should not map every empty or absent field to "none", because the meaning varies by field.

*Empty means none.* In `claude_artifact_sharing_updated`, `write_group_ids` is empty when no admin-managed group (`rbac_group_…`) has members with edit access after the change. Since it mirrors the standing grants in the way `read_group_ids` does, store it as the full state after the update and not as a list of additions.

*Empty depends on a second field.* In `ccr_agent_created`, which records a new Claude Code agent, an empty `default_source_urls` means "no default repositories" only when `omitted_source_url_count` is zero. A non-zero count says that many entries were dropped because no safe credential-free URL could be rendered for them.

*Absent means unknown.* A `claude_artifact_viewed` activity has a required `claude_artifact_id`, while `claude_artifact_version_id`, the version the user was served, is supplied only when known.

*Absent means inherited.* An agent without `guest_policy` follows the default policy for Slack channels with guest users and for Slack Connect channels shared with other organizations. Explicit values are "allow", "restrict" and "channel", the last limiting the agent to that channel's own content and configuration. Reports should note that "allow" yields no more than "channel" access in Slack Connect.

*Absent means no value on this agent.* The `delegation_result_policy` field governs member review before Claude posts results of Claude Tag tasks that use personal connectors: "choice" leaves it to each member, "review" has members review every result, and "direct" does not offer reviewing every result. Outside the Enterprise plan it has no effect.